# Reference card: which rule did a rejected tool change break?

With the `inline-tools-2026-09-15` beta header, a Claude Messages API request can append a `role: "system"` message whose `tool_addition` block holds a `tool_definition`, the complete description of a tool. Several mistakes produce a 400 error, and `error.details.error_code` separates some of them.

**`tool_name_conflict`**
The definition took a name that already belongs to a different type of tool. Choose an unused name. Sending a newer version of the same tool under its existing name is allowed and doesn't raise this code.

**`available_tools_limit_exceeded`**
One of four ceilings was passed:

| What is measured | Maximum |
| --- | --- |
| Deferred tools available after any message | 10,000 |
| Tools defined after the first user message and available after any message | 10,000 |
| Combined size of definitions sent after the first user message and still available after any message | 4 MB (4,194,304 bytes) |
| Rendered tool text | 4 MB (4,194,304 bytes) |

A deferred tool is one declared with `defer_loading: true`.

**An error saying that the tool can't be defined in a message**
The definition was for computer use or browser use. Custom tools and other Anthropic-defined client or server tools can be defined by value, but these two can't while the feature is in beta. Put them in `tools`, then add them with a `tool_reference`.

**A 400 when all of `tools` is deferred**
A request needs at least one non-deferred tool unless two conditions both hold: it carries the `inline-tools-2026-09-15` header, and `messages` includes a `tool_addition` block. If either is missing, the request is refused.